**Advice column: "The eval said my prompt was better, but production disagrees"**

*I rewrote the system prompt for our Claude API app, and it beat the old one in a single eval run. After shipping, nobody can see an improvement. What went wrong?*

Three explanations deserve a look, and all of them concern the eval.

The gain may have been noise. One rep (a single trial of each case) is a point estimate with no error bar. A difference means something only when it exceeds the spread between repeated runs, and a single run cannot show you that spread. Your runner has to support multiple reps, and the numbers it reports need intervals.

You may also have tested something other than your app. Does the runner invoke the application's real entry point, or does it rebuild the API call on its own? A rebuilt call measures a different setup and gives no warning. Diff five things against what ships: the system prompt, tool definitions, model version, sampling parameters and scaffolding.

A different model may have answered. Provider fallbacks and capacity reroutes can substitute one model for another, which leaves a score that measures nothing. The request only records what you asked for, so look at the `model` field of the response. Confirm it on a smoke case, then assert it on every call.

How quickly you can investigate depends on what you saved. If full per-case trajectories exist, you can follow a surprising score back to either a fact about the model or a bug in the eval, and you need no new run to do it. If they don't exist, add them first, because saving them is the highest-leverage habit for keeping an eval debuggable.